**Q: Does Git traffic need special treatment at the proxy in front of a self-hosted Claude Managed Agents server on Kubernetes?**

It needs a longer read timeout. Configure two values on the load balancer or ingress that sits in front of the `cma-server` Service:

| Requests | Read timeout |
| --- | --- |
| Git requests, on paths matching `^/cma-[a-z]+/git/` | 10 minutes |
| Everything else (the default) | 2 minutes |

Match on that pattern exactly, so that the Git paths get the 10-minute value. Two more rules cover every response, Git or not. The proxy must pass responses through unbuffered, and it must never cache one.